**Q: Am I right that Clay's own team saved hundreds of hours by automating data gathering with Claude? What were they collecting?**

Yes. Anthropic's case study on Clay, the sales outreach platform for RevOps and growth teams, says the company saved hundreds of hours internally by pairing Claude with Claygent, its AI research agent. The automated gathering covered 10-K URLs, LinkedIn profile summaries and contact research such as podcasts, events and panels. The case study labels this use "data collection and resource optimization." A separate internal use, called feedback insights, involved categorizing and tagging feedback for product analysis.